**`tasks/get` for modern-era MCP tasks**

`tasks/get` is the only method the MCP Inspector polls for tasks on a modern-era connection (MCP revision 2026-07-28). The modern era has no `tasks/list`, so clicking **Refresh** polls again the task handles the client already holds. Once a task has completed, its result is inlined, and the full task object shows `resultType: complete`. The blocking `tasks/result` call used on legacy connections is not made.